An associate at a law firm looks after brands for several clients. On Monday morning he needs to see which renewals are approaching, and then move from one client's matter to another's.

The IP Counsel Plugin in Anthropic's claude-for-legal repository offers two commands for this:

```
/ip-legal:portfolio
/ip-legal:matter-workspace
```

The portfolio command is the registration and renewal tracker. It shows what's due, what's filed and what needs action, which answers his deadline question. The matter-workspace command manages matter workspaces, with the operations new, list, switch, close and none. A workspace isolates each client or matter so that context does not leak across them, and switch is the operation he uses to change matters. That second command is for multi-client private practice only, so it suits his firm but is not intended for an in-house team.